**Questions and answers: caching, context and speed in the Anthropic Python SDK**

*When did the one-hour cache lifetime become generally available?*
Version 0.64.0 of the Anthropic Python SDK (2025-08-13) made the 1 hour TTL (time to live) cache control generally available.

*Is automatic caching part of that same release?*
No. Automatic caching is the name for top-level cache control, which version 0.83.0 added on 2026-02-19, about six months later.

*Which release introduced `context-1m-2025-08-07`?*
That was 0.63.0 (2025-08-12), which added it as a beta one day before the cache TTL release.

*Where does context management start?*
Context management features first shipped in 0.69.0 (2025-09-29). Clearing thinking as part of context management was not in that release; it was added in 0.72.0 (2025-10-28).

*What about memory tools?*
Filesystem memory tools gained support in 0.86.0 (2026-03-18).

*Which version added adaptive thinking?*
Version 0.78.0 (2026-02-05) did, in the same release as Claude Opus 4.6.

*Did fast mode arrive with Claude Opus 4.6?*
It arrived two days afterward. Version 0.79.0 (2026-02-07) enabled fast mode, and the model it named was `claude-opus-4-6`.

*How far back does fine-grained tool streaming go?*
The client added support for `fine-grained-tool-streaming-2025-05-14` in 0.54.0 (2025-06-10), the oldest release mentioned here.

*One application wants adaptive thinking, fast mode on `claude-opus-4-6`, automatic caching and the ability to clear thinking. What is its earliest usable version?*
The four releases involved are 0.78.0, 0.79.0, 0.83.0 and 0.72.0, so the answer is 0.83.0. Adding filesystem memory tools would move it to 0.86.0.